Each firing of a cron-scheduled deployment in Claude Managed Agents (beta) creates a session, and one field on the deployment gives those sessions async tools. Turning them on is the recommendation for new deployments. A developer doing so should know that a client answers calls differently once async tools are in play. The field is `async_tools`, passed to `client.beta.deployments.create` in the Python SDK like this:

```python
async_tools={"type": "enabled"},
```